Tomás labels his studio's Claude API environments with his own tags, such as the owning team and a project code. One project has ended, and he wants its tag gone while giving the team tag a new value. He has been looking for a separate call that removes a tag.

The Claude API's beta Update Environment method, `POST /v1/environments/{environment_id}`, does both in one request. Its optional `metadata` parameter holds user-provided key-value pairs, and setting a key's value to null or to an empty string deletes that key:

```json
{"metadata": {"team": "audio", "project": null}}
```

Here `team` is set to `audio` and `project` is deleted. Sending `"project": ""` deletes it too, so an empty string cannot be used to store a blank value under a metadata key.